When the inventory-management agent in the StockPilot workshop is asked to "notify", "alert", "email" or "tell ops", one skill is meant to be loaded for the job. That skill holds set formats for three kinds of message: Slack alerts, emails to suppliers and escalations. Its name is notify-templates, and it ships with Workshop W5 of Code with Claude 2026, "Compose multi-agent systems with Skills and MCP". The file sits in the GitHub repository anthropics/cwc-workshops under the path `agent-decomposition/.claude/skills/notify-templates/SKILL.md`.